Six state attorneys general, those of New York, Illinois, Colorado, Connecticut, Virginia and Massachusetts, post press releases on HTML pages with no RSS. HTML is also the only format for NYDFS and for the German BfDI, while an email list is the channel noted for the California Privacy Protection Agency (CPPA). A regulator described as critical for GDPR enforcement, the DPC in Ireland, lacks RSS as well. All of them fall under "Sources without feeds" in the catalog for reg-feed-watcher, a skill of the regulatory-legal plugin in Anthropic's claude-for-legal repository.